**Q: To get the second page of service accounts from the Claude API, I just add `page=2`, right?**

The `page` parameter isn't a page number. On the List Service Accounts endpoint (`GET /v1/organizations/service_accounts`, beta organization API), `page` is an optional string that takes an opaque cursor: the `next_page` value from a previous response. Copy that value as is rather than constructing or parsing it.

```bash
curl "https://api.anthropic.com/v1/organizations/service_accounts?page=$NEXT_PAGE" \
    -H 'anthropic-version: 2026-10-21' \
    -H "Authorization: Bearer $ANTHROPIC_API_KEY"
```

Here `$NEXT_PAGE` holds the prior response's `next_page`, and the bearer value is an `org:admin` OAuth access token, not an Admin API key. Omit `page` on the first request. When `next_page` is null, no more results remain and you can stop.